How does Python code for Claude Managed Agents authenticate if no key appears in the script? The SDK client picks up credentials from its environment: an API key in `ANTHROPIC_API_KEY`, a token in `ANTHROPIC_AUTH_TOKEN`, or a profile from the CLI command `ant auth login`. That lookup happens when `anthropic.Anthropic()` receives no arguments, which is the better choice for local development than a hardcoded key. Passing `api_key` is the exception, used only when a particular key has to be injected.

```python
import anthropic

# Default: credentials come from the environment
client = anthropic.Anthropic()

# Only when a specific key must be injected
client = anthropic.Anthropic(api_key="your-api-key")
```